For Security posture reads in the Compliance API, `compliance_api_accessed` is produced by either kind of key. A key for the parent organization, which can name any linked organization, triggers it. So does a key for a single organization on Claude Enterprise, which can name only that organization. In both cases, the request to `GET /v1/compliance/organizations/{organization_id}/security_posture` must pass the key, scope, and version checks and include no query parameter; it can then succeed or fail. When the parent organization's key made the call, the activity's `organization_uuid` is `null`.